Sofia writes the Monday IT bulletin at a university department and wants to warn staff about changes to the Claude app before they land. So far she has learned of new versions from puzzled emails.

Her department's devices use Claude Desktop's slower release channel, with `releaseChannel` set to `staggered`, and its schedule usually lets an administrator tell a week ahead which release is next. Anthropic aims to move `staggered` every Thursday to the newest `stable` release that has been out for at least a week. That is usually the release that the Claude Desktop changelog dates to the Thursday before.

Sofia can read last Thursday's changelog entry and describe it as the likely arrival for the coming Thursday. The weekly pattern is only a guide: Anthropic may choose another day or another release, for example because of a critical security fix.